**The agent's summary doesn't quote the full tool result**

A market research firm's agent on Claude Managed Agents runs long survey tabulations in the background while chatting with analysts. A developer returns a large table from the custom tool and wants to see exactly what reached the agent, so he looks through the session's events for that hand-off.

In a session with async tools, a beta feature on select models, there is a step between tool and agent. The agent writes a short script that calls the tool. The tool's result goes to that script, and what the agent reads is the script's output.

The events won't reveal this step. No session event shows a script, and none shows a script's output. The developer can still follow the tool call itself, since a call that runs emits the same types of events as in any other session.